Lucía is a product designer who rarely touches a terminal. A colleague helped her set up a chat example on her laptop and then left for a meeting. She knows two local addresses are involved, and she is unsure which one shows the chat window she is supposed to review.

The project is the Simple Chat App from the anthropics/claude-agent-sdk-demos repository, a demo built on the Claude Agent SDK. Its frontend, the part a person sees and types into, uses Vite + React and runs on http://localhost:5173. That is the address Lucía should open in her browser.

The other address, http://localhost:3001, belongs to the backend, which uses Express + WebSocket. Both parts are started by one command, so if nothing is running yet she only needs:

```bash
npm run dev
```